**Isn't it better to keep one long Claude Code session going all day?**

My thinking is that more history means more context, so I fix bugs, refactor and everything else in a single conversation.

**Answer:** It works against you, because long sessions in Claude Code pile up noise. The recommended habit is one task per conversation. When you finish "fix the login bug" and move to "refactor the billing module," run this first:

```
/clear
```

That gives the new task a fresh start. You won't lose what Claude needs to know about the project: `CLAUDE.md`, the markdown file of project conventions that Claude reads automatically, carries the durable context forward, so the chat history doesn't have to.